Marco, the Primary Owner at a game studio, wants Claude to answer in a Slack channel where a visiting composer takes part as a guest. He would rather Claude not use everything it normally reaches while the composer is there. His workaround so far has been a second channel and a lot of copying.

Claude Tag, the Slack integration in beta for Team and Enterprise plans, handles this through the **Allow Claude to respond to guests** setting on channels that include Slack guests. On **Channel only**, Claude replies in the channel, but it runs with channel-only access while a guest is present. That fits Marco's case. On **Allow**, Claude replies with the full access configured for it, just as in any other channel, which suits a channel where the guest's presence should change nothing. Marco has to choose one of these actively, because the default, **Restrict**, blocks Claude from guest channels entirely.